**My long-running job gets its token from `ant` through an env var. Will it renew by itself?**

It won't. The OAuth token printed by `ant auth print-credentials` in the Anthropic CLI is short-lived, and once you pass it through an environment variable such as `ANTHROPIC_AUTH_TOKEN`, nothing refreshes it automatically. A script that runs for a long time has to fetch a token again before the current one expires.

No separate refresh step is needed, because `print-credentials` refreshes the token itself when necessary. Running it again is the whole fix:

```sh
set -a; eval "$(ant auth print-credentials --env)"; set +a
```

The `--env` flag prints `KEY=value` lines, and `set -a` exports them to processes started afterwards. Build that re-run into the job so it happens ahead of expiry.